A recipe-planning assistant on the Claude API loads three files: the company's style rules, a preferences note the cook wrote, and text saved from a recipe website. The developer used to paste all three into the system prompt on each request, which broke preserved thinking, because replayed `thinking` blocks verify only when the conversation before them is unchanged. He now appends content instead and must choose where each file goes.

Placement depends on control and trust:

- A file goes in a `role: "system"` message only if the developer alone controls it. The style rules qualify.
- A file the user expects Claude to follow can go in a user message. The preferences note fits here.
- A file or stored memory the user wouldn't expect Claude to trust goes only in a `tool_result` block. The website text belongs there, including its first version, not just later updates.